**Is REPL still the experimental tool behind CLAUDE_CODE_REPL=1?**

*An old config of mine sets `CLAUDE_CODE_REPL=1` in the TypeScript Agent SDK's `env` option to get the `REPL` tool. Is the `REPL` tool people mention today that same experiment?*

No, the name has been used for two tools. The current Claude Code `REPL` tool runs the JavaScript that Claude writes in Code Mode.

What your config refers to is an earlier experimental tool that was also called `REPL`. Setting `CLAUDE_CODE_REPL=1` in the `env` option turned that tool on through Claude Code v2.1.274. To tell which side of that version you're on, look at your SDK release: its patch number tracks the bundled Claude Code version, so SDK v0.3.191, for example, bundles Claude Code v2.1.191.